**Platform reference card: the Claude history-editing check and its beta control**

The history-editing check rejects a replayed thinking block with a 400 when the conversation before it has changed. `thinking.block_binding.prefix_mismatch_behavior` is the beta setting that controls the response to such a mismatch.

**Who is checked**

| Model | When the 400 occurs after an edit |
|---|---|
| Claude Fable 5.2, Claude Mythos 5.2, Claude Opus 5.6, Claude Sonnet 5.6 | Check applies to every account |
| Claude Mythos 5.1 on the Claude API, Vertex or Foundry | Check applies to every account |
| Claude Mythos 5.1 on other platforms | Always with `"error"`; possibly when unset |
| Claude Fable 5.1, Claude Opus 5.5 | Always with `"error"`; possibly when unset |

**The date rule on Bedrock and Vertex.** For the rows marked "possibly when unset", that possible 400 applies to accounts and projects that first used Claude on the platform on or after August 31, 2026. Those that started earlier might or might not receive it. Age grants no exemption, and the repair work is the same for all accounts.

**Where the setting can be sent**

| Platform | Beta `thinking-binding-controls-2026-08-01` |
|---|---|
| Claude API | Available |
| Claude Platform on AWS | Available |
| Bedrock | Available |
| Vertex | Available |
| Foundry | Unconfirmed |

The header is required for the field. A request that includes `block_binding` but omits the beta is refused with a 400 whose message ends `block_binding: Extra inputs are not permitted`.

Reading the tables together shows one awkward pairing: Claude Mythos 5.1 on Foundry is checked for every account, while the beta control is unconfirmed there.